Lena built a pull request shortcut for her open-source project, but contributors can't tell what it does or what to type after its name.

Two frontmatter fields in a Claude Code slash command address this. Frontmatter is the YAML block between `---` lines at the top of the command's Markdown file. The plugin-dev command-development skill says `description` gives a brief description for /help, with the example `"Review code for issues"`. The `argument-hint` field documents the arguments, with the example `[pr-number] [priority]`. Together they look like this:

```markdown
---
description: Review code for issues
argument-hint: [pr-number] [priority]
---
```

The description tells contributors the command's purpose in /help, and the hint records that it expects a pull request number followed by a priority.